**The "Unified HIPAA configuration" row**

**Unified HIPAA configuration** is a row under **Organization settings > Data and privacy** (`https://claude.ai/admin-settings/data-privacy-controls`). When an Owner sees it with a check mark, the organization has the unified HIPAA configuration, the Claude Enterprise setting that includes chat, Claude Code (local mode), and Cowork (local mode), among other products. A missing row isn't conclusive, since an organization can have the unified configuration without the row showing. In that case, ask the Anthropic account team, or Anthropic Support if the organization has no account team.